**GitHub connector for a brand skill (optional)**

The GitHub connector is an optional part of the setup for building a brand skill in Claude Cowork. A connector gives Claude direct access to a tool, and this one lets Claude read the team's design-tokens package. The benefit is that the skill, a reusable command such as /on-brand that enforces brand rules, stays in sync with what ships. A team can build the skill without connecting GitHub.